If a case set cannot tell two systems apart, a Claude API eval built on it cannot support a comparison between them. Trouble can also lie in what an individual case asks or in what it treats as correct. All three concerns are about the cases themselves, and an eval audit groups them under the name task design checks.